**Q: I'm a product manager and I keep seeing the word "multiplayer" in the Carvana story about Claude Tag. What does Carvana's engineering lead mean by it?**

Alex Devkar, SVP of Engineering and Analytics at Carvana, means product managers and engineers working through a change together. Speaking in Anthropic's case study about flows that Carvana teams were building on Claude Tag, its Slack-based AI agent, he said: "This evolution is a more collaborative environment where product managers and engineers can move from identifying a bug or proposing an idea to developing and shipping a solution together." He then named what he sees as essential: "That work can begin in the tools where teams already collaborate, without every step requiring someone to open a code editor. That's the key in a multiplayer environment."